**How does the Cookbook's security agent know that the work is authorized? Do I repeat that in every prompt?**

The Claude Cookbook vulnerability detection agent (April 2026, Python Claude Agent SDK) writes the scope once, in a string named `ENGAGEMENT_CONTEXT`, and gives it to every agent through `system_prompt`. It records three things: the code owner authorized the assessment, the work happens in an isolated read-only sandbox, and findings are headed for responsible disclosure. Each pipeline step therefore works from the same documented ground rules. The threat-model agent, for example, appends it to the `claude_code` preset:

```python
system_prompt={"type": "preset", "preset": "claude_code", "append": ENGAGEMENT_CONTEXT},
```

For any real target, you must keep all three claims true.